Limited access is Anthropic's label for Claude models that only verified organizations can use. Verification happens through Anthropic's verification programs, of which the Cyber Verification Program is one example. In the Message Batches API price list, Claude Mythos 5.2, Claude Mythos 5.1 and Claude Mythos 5 carry this restriction. An organization that wants one of these models requests access by applying to whichever program covers its use case.